A beekeeper leaves a hive-log app in the background, the phone closes it, and on reopening the app restores the chat with Claude Opus 5.5 while rebuilding its instructions and tool list from current settings. The messages are identical, but earlier `thinking` blocks no longer pass the Claude API's prefix check, which preserved thinking uses to confirm that everything before a block is unchanged.

This is `system_and_tools_changed`, with kind `multiple`. The diff script `prefix_diff.py` shows a system change and a tools change together, with messages untouched. A restart or resume that re-derives both is one cause, and a connector landing on request 2 is another, so startup, resume and reconnect paths are the code to inspect.

Save the prompt and tool text alongside the messages, and replay that stored text after every restart. Do the same across model switches.